**Q: We sell online and in person, so money comes in from a few directions. What does the business-pulse skill look at on the payments and orders side? And would I see it if a customer disputed a charge?**

The business-pulse skill in Anthropic's small-business plugin pulls 7-day settlements, the sales trend, and failed or pending transactions from PayPal or Square. If Stripe is connected, it reads settlements, the sales trend, failed payments and any new disputes, and a fresh Stripe dispute goes straight to the watch list of urgent items. For commerce, a connected Shopify store supplies orders, revenue, the sales trend and fulfillment issues, while a connected Square account also supplies fulfillment issues.